`ANTHROPIC_API_KEY`, `ANTHROPIC_AUTH_TOKEN` and `ANTHROPIC_BASE_URL` have no effect on the SDK clients for Claude Models on Google Cloud (Anthropic managed). These beta clients, such as `AnthropicGoogleCloud` in Python and TypeScript, ignore all three variables. The platform has no API keys at all, and the Claude Console cannot create one for the Anthropic organization tied to it. Authentication uses a Google access token from Application Default Credentials.